Priya runs organic search reporting at a small agency. Her team keeps hitting the same technical snags when pulling Google search data: exports that stop short, totals that disagree and requests that get rejected. She wants Claude to have ready-made guidance for this kind of work.

The Claude marketplace on claude.com lists a plugin called GSC (Search Console) Optimizer - Automations.app, where GSC stands for Google Search Console. Its listing describes a bundle of 12 technical Google Search Console optimizer skills. They cover property mapping, authorized read queries, pagination, data freshness, filters, GA4 alignment, bulk export and report QA. That range matches Priya's problems, since pagination, filters and report QA are all named areas. To get it, she opens the plugin's marketplace page and uses the "Add to Claude" button, which brings the skills in as one plugin.